`settings.json` in Claude Code does not read an `mcpServers` key, so MCP servers added there never appear. Server definitions go elsewhere, depending on scope. Project servers belong in `.mcp.json` at the repository root. User-scoped servers are added by running `claude mcp add --scope user`. The `/mcp` command then shows connected servers and their status.